Rule R3, teach-up via prerequisites, in the social studies reference of Anthropic's `k12-lesson-differentiation` skill says below-level scaffolds route students up to grade-level work and are not "just easier." Its good example is a guided annotation frame, SOAPS (Source, Occasion, Audience, Purpose, Subject), that scaffolds the sourcing routine and that students apply to the same grade-level source task. Its bad example is a shorter text, simpler vocabulary or fewer sources.